Priya runs platform engineering at a logistics company. Her nightly route-planning job authenticates as a non-human identity, and it now has to work inside the workspace that the dispatch team uses. She knows the identity's ID and wants a single call that grants it a place there.

The Claude API has an endpoint for this, Add Workspace To Service Account: `POST /v1/organizations/service_accounts/{service_account_id}/workspaces`. The service account is named in the path, and the request body names the workspace and the `workspace_role` that the account should have in it.

```
POST /v1/organizations/service_accounts/{service_account_id}/workspaces

{"workspace_id": "workspace_id", "workspace_role": "workspace_developer"}
```

Priya has to send the request with an OAuth access token that has the `org:admin` scope, because this endpoint does not accept Admin API keys. A successful call returns a `ServiceAccountWorkspaceMember` object that describes the membership.